How long a worker agent lives separates two of the coordination patterns Anthropic describes. A worker that ends as soon as it hands back the result of a single bounded subtask is a subagent, as in the orchestrator-subagent pattern. A worker that carries on through many assignments, is not reset by its coordinator between them, and performs better over time as context and domain specialization build up is a teammate. That persistent kind of worker belongs to the agent teams pattern.